**Testing in Claude as a custom connector**

Testing as a custom connector means adding your MCP server, a program that gives Claude tools, to Claude by URL and checking that it works there. The test covers three things:

- the connection between Claude and the server
- the list of tools the server offers
- a real tool call made from a chat

Claude has to be able to reach the server over the internet for this, so a server still on your own machine is exposed through a tunnel.